`group_by[]=rbac_group_id` on the Claude API's Get Chat Project Usage endpoint (Claude Enterprise plan, `read:analytics` scope) breaks chat project activity out per RBAC group. It attributes a user to every group they held at any point during each covered UTC day. As a result, the grouped rows are not an exclusive partition, and they can sum above org-level totals.

```
GET /v1/organizations/analytics/apps/chat/projects?date=2026-03-02&group_by[]=rbac_group_id
```